**Q: What does Anthropic say an "AI-first" retailer does differently?**

According to Anthropic's Enterprise AI Transformation Guide for Retail, AI-first retailers differ in five ways. They deliver hyper-personalized shopping that feels like having a personal stylist, even in mass-market contexts. They can identify trends before competitors, which improves the odds of getting the right products to the right stores weeks earlier. They avoid the "out of stock" frustrations that send customers to competitors. Their service is more consistent and high-quality across every channel and touchpoint. Finally, they make data-driven decisions in real time instead of relying on last week's reports.